Handling a growing workload efficiently is one benefit Anthropic attributes to building applications on modern programming languages, frameworks and architectures. Set beside the legacy version, the modern application is said to cope better with added load, and it often needs fewer resources and costs less to operate. This point belongs to the "Speed and scale" part of the case for modernization in Anthropic's Code Modernization Playbook.